**Briefing: Anthropic's internal Sales plugin for Claude Cowork**

*Status as reported in Anthropic's article of June 5, 2026.*

**What it is.** Jared Sires, Anthropic's go-to-market product manager, builds sales tools with Claude Code. To make them scale across the wider team, he ships them with Claude Cowork, packaging skills and MCP connectors (links between Claude and outside tools) into a plugin that anyone can install in minutes.

**Adoption.** Roughly 80 percent of Anthropic's sales org was using the plugin within months of its launch. The other 20 percent were largely new hires. Sires considered them the next challenge, because the skills were built specifically to help people ramp faster.

**What a new hire gets.** Installing the plugin on day one provides 20-plus skills already wired into seven tools: Salesforce, Intercom, Gong, Google Calendar, Gmail, Google Drive and BigQuery. Before it existed, every new hire spent weeks working out a personal workflow.

**Anchor skills.** Two skills anchor the package:

- `/customer-context` pulls a 360-degree view of an account across all of those connected sources in about 90 seconds.
- `/pipeline-management` surfaces at-risk deals, forecasting guidance and progression recommendations.

**Scheduling.** The package also integrates with Cowork's scheduling feature, which lets reps queue skills to run automatically.